An online furniture retailer already connects Claude to its order-lookup tools from one Kubernetes cluster. The team now wants a second cluster to serve the same connection, and the plan is to copy the configuration file over unchanged.

This is another install of an existing MCP tunnel in Claude Enterprise, and most of the Helm `values.yaml` does stay the same: the tunnel ID, the domain, and the routes. The replica count needs attention. All installs of a tunnel together should run three tunnel clients at most, each pod runs one, and `gateway.replicaCount` defaults to 2.

With the first cluster on the default, an unchanged copy would bring the total to four. The second cluster therefore adds a count of 1 under its existing `gateway` key, for a total of three:

```yaml
gateway:
  replicaCount: 1
```